**Q: We'd love to put Claude Academy courses inside our company's learning platform. Can we buy a license and host them? We'd even be up for co-creating a course.**

Licensing isn't available. Anthropic doesn't license Claude Academy content, and it doesn't supply the courses for a company to host internally. What you can do is link out: your own website or learning platform is welcome to point to Claude Academy courses, and learners then take them on Academy. Co-creating a course isn't open at present either. Because of how many requests it receives, Anthropic isn't accepting content partnerships right now. For your platform, adding links to the courses is the supported route.